**Ordering a user's words and a reminder for Claude Sonnet 5.5**

On some steps of an agentic turn, the user has typed something and the application also wants to send Claude Sonnet 5.5 a reminder. Combining the two in one block is to be avoided in every case, since the model sometimes takes real user messages for injected instructions. The user's words come first, as a text block after the last `tool_result` in the user message. The reminder, or any other harness notice, follows separately as a mid-conversation system message.